The Flutter Video Sessions use case in the partner-built Zoom plugin for Claude describes a typical four-step flow for a Flutter app built on the Zoom Video SDK. In step one, the backend signs a short-lived Video SDK JWT. In step two, the Flutter app initializes the SDK and binds event listeners. Step three has the app join the session and activate media and helpers. The fourth and last step is for the app to leave and clean up explicitly.